# Who decides: prompts and checks in Claude Desktop v19.28495.1

An action in Claude Desktop may wait for a person, pass through an automated check, or simply proceed. For third-party (3P) deployments, v19.28495.1 (2026-12-15) shifted several actions among these categories.

Browsing in Auto moved toward fewer prompts. In the built-in browser, Claude began opening most new sites without asking, with banks and high-risk sites remaining exceptions. Claude in Chrome changed similarly where the claude.ai Admin Console manages Claude Desktop: tasks in Auto use most sites unprompted, and Auto's safety check judges what Claude does there.

Manual mode in the Claude tab gained a check. On a gateway or an Anthropic API key, the provider became able to examine shell commands even with Auto mode off, and a flagged command doesn't run. Requests include details such as folder paths and a user name. `inferenceGatewayAutoModeServerChecks` is meant to be turned off, followed by a restart, only when messages fail on a gateway.

Outside Auto, approval cards in tasks and chats gained "Allow for this task" for write tools of the built-in GitHub and Microsoft 365 connectors. Sending messages and changing events still prompt each time, and `ask` in `toolPolicy` forces the same for another tool.

Interactive pages from MCP servers can now load from websites that only their server's resource list names. In Code, each press of Allow once lets a page send Claude a message, and a page can use its own local server's tools that the person switched off for Claude, but not tools the organization blocks.

Finally, new Code sessions in a folder on the computer can start during typing, so a trusted folder's hooks and MCP servers run without anything being sent.